**My PDF is far below 500MB, yet Claude says "Uploaded file is too large." Why?**

Check how many pages it has. Claude doesn't accept PDFs over 1000 pages, and trying to upload one produces exactly that "Uploaded file is too large" error. The page limit is separate from the 500MB-per-file limit on chat uploads, so a 1,200-page manual is rejected even when it takes up little space on disk. Splitting the document into smaller PDFs of 1000 pages or fewer gets you within the page limit. Be aware that Claude reads only the text of PDFs between 101 and 1000 pages.